When a garden supply shop retired its weekly newsletter, the developer removed the newsletter service's Google Cloud access and considered the job finished. The following Monday, the agent ran again and produced another draft.

The agent was a scheduled deployment, which starts sessions on a schedule, in Claude Managed Agents (beta) on Claude Models on Google Cloud (Anthropic managed). Taking away Google Cloud access does not stop such a deployment. The deployment itself offers two controls:

- **Pause:** no new scheduled runs start, but manual runs are still allowed.
- **Archive:** the schedule ends permanently.

Since the newsletter is gone for good, archiving fits. A temporary break would call for pausing. Neither choice touches sessions that have already started, which keep running. If Monday's session is still active, the developer has to stop it separately by sending it a `user.interrupt` event by itself.